A board member at a retail chain has been asked what checks a company can put around its AI systems, and he would like to see how a large professional services firm organizes its own. KPMG's answer is its Trusted AI framework, which KPMG US Vice Chair Todd Lohr called foundational to how the firm innovates in a November 2026 interview with Anthropic. Lohr named four elements: rigorous testing, ongoing monitoring, human oversight, and independent assurance. Their purpose, he said, is to help ensure AI systems remain transparent, reliable, and aligned to their intended purpose. He connected the framework to KPMG's responsibility, as a professional services firm, to help organizations realize the value of AI safely and securely while preparing for what comes next.